The LetsBot connector for Claude limits access to the account of the person using it, according to its marketplace listing. The listing names OAuth as the mechanism and states: "Everything is scoped to your account via OAuth; you only ever see your own data." LetsBot itself is a WhatsApp Business management platform.